**Working with the full-resolution version of an MCP image**

To crop or convert an image that a Model Context Protocol (MCP) tool returned, Claude can use the original file rather than the inline copy, which may have been scaled down or compressed. In v2.1.283 or later, Claude Code keeps the original bytes on disk and passes the path to Claude, so tools such as Bash can operate on them. No file exists if session persistence is disabled through `--no-session-persistence` or `CLAUDE_CODE_SKIP_PROMPT_HISTORY`; the inline copy is then all Claude receives. Otherwise the image lands under `~/.claude/projects/`, in the session's `tool-results` directory.